Typing a free-form reply in a Claude Code dialog works normally even when some of its characters are bound as shortcuts. If Space, a digit or a plain letter has a custom keybinding, that character still appears when typed into a focused text field within a dialog or panel. Claude Code skips binding matching for printable keys there unless Ctrl, Alt or Cmd is held. An example of this kind of field is the `Other` answer offered when Claude asks a question.